**Q: What areas does Planday for Claude cover?**

The early-access Planday integration for Claude lists four core capability areas. Scheduling lets you view, create, assign and publish shifts by department, employee or date. Employees lets you look up staff groups, roles and department structures. Absence lets you check live leave balances and review absence policies. Compliance lets you check working-time rules on a schedule. You reach all four by asking Claude in conversation once your Planday account is connected.